**Q: Two links with nearly the same name: "Prompting best practices" and a blog post on "best practices for prompt engineering". Duplicates?**

They're separate resources with different coverage. "Prompting best practices" is Anthropic's living reference for Claude prompting techniques, from clarity and examples to XML structuring, role prompting, thinking and prompt chaining, and it includes model-specific tuning guidance for Claude's latest models. Start with it when you're improving a prompt for Claude:

https://platform.claude.com/docs/en/build-with-claude/prompt-engineering/claude-prompting-best-practices

The blog post deals with general prompt engineering craft, going beyond techniques that are specific to Claude. Read it when you want that wider view:

https://claude.com/blog/best-practices-for-prompt-engineering